**Decision guide: picking a `ToolChoice` mode for MCP sampling**

Before you choose, check the status of the feature. As of Model Context Protocol (MCP) version 2026-07-28, SEP-2577 deprecates `ToolChoice` and its neighbors under `sampling/createMessage`: `SamplingMessage`, `SamplingMessageContentBlock`, `ToolUseContent` and `ToolResultContent`. The specification keeps them for at least twelve months.

`ToolChoice` controls tool selection for a sampling request and has a single optional field, `mode`.

| What the request needs | `mode` | Rule for the model |
|---|---|---|
| A tool may or may not help | `"auto"` | It decides whether to use tools. This is the default. |
| The answer has to involve a tool | `"required"` | It MUST use at least one tool before completing. |
| No tool call is wanted | `"none"` | It MUST NOT use any tools. |

A live weather question that should never be answered without a lookup suits this value:

```json
{"mode": "required"}
```

Under `"auto"` or `"required"`, be ready for `ToolUseContent`, the block in which the assistant asks to call a tool:

```json
{"type": "tool_use", "id": "call_abc123", "name": "get_weather", "input": {"city": "Paris"}}
```

All four fields shown are required. `name` identifies the tool to call, and `input` holds arguments that conform to that tool's input schema. An optional `_meta` can accompany them.

Code that reads sampling messages should know the full set of block types. `SamplingMessageContentBlock` covers `ToolUseContent`, `ToolResultContent`, `TextContent`, `ImageContent` and `AudioContent`, five in total.